**Keeping a less trusted workload away from another workload's secrets**

Two workloads that start Claude Managed Agents (beta) sessions in the same workspace can both reference the vaults in it. When their trust levels differ, put their vaults in different workspaces and confine each workload to its own. An API key scoped to a single workspace is the fallback way to confine it. The preferred way avoids a long-lived key that could leak by issuing short-lived Claude API access tokens to the application, through a Workload Identity Federation rule enabled in that one workspace only.